A developer at a network-monitoring company has prototyped an alert summarizer on Claude Fable 5.2. A colleague suggests moving to Claude Mythos 5.2, assuming that the different name means a bigger context window or a new price tier, and the developer starts drafting a fresh cost model.

That spreadsheet is unnecessary. Claude Mythos 5.2 is the same model as Claude Fable 5.2, and the two share their specifications and pricing: a 1M-token context window, 128K tokens of max output, and $8 input / $40 output per million tokens. What separates them is who can use them. Claude Mythos 5.2 is available only to organizations verified through Anthropic's verification programs. The team's existing estimates carry over unchanged, and the open question is whether the company has been verified.